**A coworker doubled our output budget on Claude Sonnet 4.6 "because the troubleshooting page says so." Does it?**

It says so for different models. In the structured outputs troubleshooting advice for JSON that is cut off, the note about leaving room for twice the output describes only models later than Claude 5.5. Claude Sonnet 4.6 is numbered below that line, so the note isn't a reason to double anything.

Two neighboring notes have the same restriction: the one on output that the response doesn't return, and the one on stopping before the limit. Set all three aside when you diagnose truncated JSON on Claude Sonnet 4.6, Claude Mythos Preview or any other model numbered 5.5 or lower.